A request that spells a project tag key `COST_CODE` can get back rows that show `cost_code`, if that is how the key is stored. Usage and Cost Analytics API report requests (beta header `analytics-usage-cost-2026-08-24`) treat keys without regard to case, but `CC-4410` and `cc-4410` are different values. To read a row's tag value, code looks it up under the stored key rather than the spelling it sent. The stored keys can be listed with an Enterprise Admin API key that has the `read:project_tags` scope.